**Do we need to shut down our tunnel stack first, before getting a new token for an MCP tunnel on Claude Platform?**

No shutdown is needed. Clicking **Rotate token** on the tunnel's detail page in the Claude Console invalidates the current token and issues a new one, but cloudflared connections that are already established are not severed.

That lets you work in three steps: rotate the token, redeploy the tunnel stack (the components running inside your network) with the new value, and let the old connections drain. The old token is invalid once you rotate, so the redeployed stack has to carry the new one. The rotation is also recorded in your organization's Compliance API activity log. MCP tunnels are in research preview.